A Go service that triages building-maintenance requests runs Claude Sonnet 5.5 with `thinking: {"type": "between_tools"}`. When the developer tries to raise Claude's diligence mid-thread for a tricky boiler fault, the Claude API replies with a 400 saying that effort cannot change when thinking is disabled.

The attempted change is per-message effort, a beta (header `mid-conversation-output-config-2026-07-01`) that sets the level through an empty system message. It is rejected in these combinations:

- Claude Sonnet 5.5 with `thinking: {"type": "between_tools"}`
- Claude Opus 5 with `thinking: {"type": "disabled"}`
- Claude Haiku 5.5 with `thinking: {"type": "disabled"}`

Two fixes allow the level to vary. One is to omit the `thinking` field, which the Go and C# SDKs call `Thinking`. The other is to send `thinking: {"type": "adaptive"}`.